**Q: Zoom OAuth errors 4711, 4735, 4741: causes and fixes?**

All three appear in the error table of the Zoom plugin's zoom-oauth skill. Error 4711, "Refresh token invalid", means that the token's scopes don't match the client's scopes. Error 4735, "Owner of token does not exist", shows up when the user was removed from the account, and the solution is to re-authorize. Error 4741, "Token has been revoked", is fixed by using the most recent token from the latest authorization. For the complete list of Zoom OAuth errors, the skill refers to its `references/oauth-errors.md` file.